Inbound auth, IAM, rate limiting and cold-start tuning are the four subjects that one Claude plugin marketplace listing groups together as production hardening for AI agents on AWS. The exact phrase is "production hardening (inbound auth, IAM, rate limiting, cold-start tuning)". Skills for these subjects come with AWS Agents, the plugin described as a way to build, deploy and operate AI agents on AWS.